**Questions and Answers: The Numbers Reported for Dreaming and Outcomes in Claude Managed Agents**

*Where do these figures come from?*
They appeared in Anthropic's announcement of May 19, 2026, which launched dreaming in Claude Managed Agents as a research preview and made outcomes, multiagent orchestration, and webhooks available to developers building with Managed Agents. Anthropic's overall claim was that the updates make agents more capable at handling complex tasks with minimal steering.

*How much did outcomes improve task success?*
Outcomes has an agent work toward a developer-written rubric while a separate grader checks the result. In Anthropic's testing, it improved task success by up to 10 points over a standard prompting loop. The hardest problems saw the largest gains.

*Did it help with generating files?*
On Anthropic's internal benchmarks it did, with task success at +8.4% on docx and +10.1% on pptx.

*Was a customer result reported for outcomes?*
Wisedocs built a document quality check agent on Managed Agents that grades each review against the company's internal guidelines using outcomes. Its reviews ran 50% faster while staying aligned with the team's standards.

*What was reported for dreaming?*
Dreaming is a scheduled process that reviews sessions and curates agent memory. Harvey, which coordinates complex legal work such as long-form drafting and document creation on Managed Agents, saw completion rates go up about 6x in its own tests. Dreaming lets Harvey's agents retain lessons between sessions, among them filetype workarounds and tool-specific patterns.